**Q: I'm debugging preserved thinking and a request with an inserted system message came back 400. Does that mean my thinking signatures broke?**

Check the message's position first. The Claude API accepts a mid-conversation `role: "system"` message in just two places: after a user message, or after an assistant message that ends in a server-tool result. In any other spot, for example after an assistant message ending in ordinary text, the response is a 400.

That 400 is a placement error and not a binding failure. Binding refers to the preserved thinking check on models such as Claude Fable 5.1, which matches each thinking block's `signature` against the conversation before it. Moving the new system message so that it follows a user message, such as the `tool_result` turn, fixes the placement.